**Q: Two integration questions about Anthropic's Rust crate: can my Claude API calls show up in OpenTelemetry, and can I convert its timestamps into the date library I use?**

Each of these is an optional Cargo feature of the `anthropic` crate (public beta). Enabling `opentelemetry-0_33` produces an OpenTelemetry span for every API call.

For dates, the crate has its own `Timestamp` and `Date` types. The `jiff-0_2` feature adds conversions between them and the types of the jiff crate, and `time-0_3` does the same for the time crate. Pick the one that matches your library, for example:

```sh
cargo add anthropic --features opentelemetry-0_33,time-0_3
```

None of the three features is enabled by default.